The S&P Global plugin for Claude offers an industry deal flow digest, and its listing shows the feature with the prompt "What deals closed in AI/ML this month?" The output described is a single-slide .pptx file that summarizes recent funding round activity across the sector and includes key takeaways. It is sourced from S&P Capital IQ.